"Description the agent sees" is a field in the tool spec template of Anthropic's single-agent-loop-kit, the file `skill/templates/tool_spec.md`. It holds the text about the tool that is shown to the agent. The template sets both the content and the length:

```markdown
**Description the agent sees** (what it does and when to use it, one or two sentences).
```

The description covers two points, the tool's function and the occasion for using it, and runs no longer than two sentences.